Update Bundle Repositories, a beta Claude API endpoint for Claude Tag Bundles, can move a GitHub repository between write access and read-only access when the request includes both lists. Send `repositories` (write access) and `read_only_repositories` (read-only access) together, each as a whole list. If a Bundle grants write access to `acme/api` and `acme/docs` and has no read-only entries, this body moves `acme/docs` to read-only:

```json
{
  "read_only_repositories": ["acme/docs"],
  "repositories": ["acme/api"]
}
```